**Q: Will we lose our Claude artifacts moving from chat-only HIPAA to the unified HIPAA configuration?**

They aren't deleted. Artifacts, including existing ones, turn off until an Owner accepts the notice again on the Artifacts page. On this Enterprise move, an Owner can also restore these in Organization settings:

- Ask your org and interactive content: Capabilities > Data sources
- Connectors in artifacts: Capabilities > Visuals
- Claude for Microsoft 365's "Let Claude work across apps": Office Agents
- Claude Design and Claude Science: each product's own page
- Cloud session sharing: Data and privacy > Sharing
- Computer access: Capabilities > Remote sessions

Members must approve their local scheduled tasks again. Turning a feature on doesn't change whether your Business Associate Agreement (BAA) covers it.